Starting a prior authorization review means choosing between one's own documents and a ready-made case. Option (A) takes a path to each PDF: a request form with member info, requested service and provider details, then clinical notes or H&P, diagnostic imaging reports and laboratory results, with extras like PFTs or specialist consults optional. Option (B) loads the pre-configured sample stored in `assets/sample/`. The choice is presented at startup by `prior-auth-review-skill` from Anthropic's GitHub repository anthropics/healthcare:

```
Enter your choice (A/B): ___
```